No refusal occurred on the turn, no `fallback` block is present, and yet the fallback model wrote the reply. On the Claude API, with the server-side fallback beta in use, such a turn is confirmed by looking for its `fallback_message` entry. The request went straight to the fallback model without any model declining first, a behavior called sticky routing.